A bakery's ordering site already checks its web forms with Zod, and the developer would like Claude's allergen lookups described the same way.

The Anthropic TypeScript SDK provides `betaZodTool` for the beta tool runner, which runs tools when Claude calls them. It is imported from `@anthropic-ai/sdk/helpers/beta/zod`, needs Zod 3.25.0 or higher, and takes four fields: `name`, `description`, an `inputSchema` written as a Zod schema, and an async `run` function that returns the result.

```typescript
import { betaZodTool } from "@anthropic-ai/sdk/helpers/beta/zod";
import { z } from "zod";

const allergenTool = betaZodTool({
  name: "get_allergens",
  description: "List allergens in a bakery item",
  inputSchema: z.object({
    item: z.string().describe("The item name, e.g. almond croissant")
  }),
  run: async (input) => {
    return JSON.stringify({ allergens: ["nuts", "gluten"] });
  }
});
```

The result is an object, so `run` encodes it with `JSON.stringify`. The finished tool is passed in `tools` to `client.beta.messages.toolRunner`.